## Decision Guide: Zoom Rivet Modules, Auth and Options

Three early decisions shape an app built on Zoom Rivet, according to the rivet-sdk skill in the partner-built Zoom plugin from the `anthropics/knowledge-work-plugins` repository.

**Which module clients does the app need?** A module client bundles auth, webhook handling and REST wrappers. The skill lists `ChatbotClient`, `TeamChatClient`, `Meetings*Client`, `Users*Client`, `Phone*Client` and `VideoSdkClient`. Modules can be combined, and the skill offers two example pairings. For a bot that also looks up channels, it pairs `ChatbotClient` with `TeamChatClient`. For admin automation, it pairs `UsersS2SAuthClient` with `MeetingsS2SAuthClient`.

**Which auth model applies?** The answer depends on the module.

| Module | Auth model |
|---|---|
| Chatbot | Client Credentials |
| Team Chat, Meetings, Phone, Accounts, Users | User OAuth or S2S (server-to-server) OAuth |
| Video SDK | JWT (JSON Web Token) auth for the Video SDK API |

Only the middle row leaves a choice between two models. The bot pairing spans two rows: its Chatbot module uses Client Credentials, while its Team Chat module uses User OAuth or S2S OAuth.

**Which client options must be set?** They fall into three tiers.

- `clientId` and `clientSecret` are required.
- `webhooksSecretToken` is often required.
- `accountId`, `installerOptions`, `receiver`, `port` and `tokenStore` are conditional.